Windows PowerShell 5.1 adds a byte order mark, which makes it a risky tool for writing a Safety Case response file in Enterprise Frontier Safeguards (beta). That file tells Anthropic what your team found after investigating a Safety Case, and it must be plain JSON with no byte order mark. A file that has one is invalid, and Anthropic treats it as no response. Anthropic also doesn't report invalid files, so check for the mark yourself.